# Questions about debugging auto mode rules on Claude Code self-hosted runners

These answers cover Claude Code self-hosted environments, which are in public beta on Team and Enterprise plans.

**I set `--server-auto-mode-lists all`. Why do my sessions have no rules from the server?**
The control plane, which Anthropic runs, has to ask the runner to apply its auto mode classifier rule lists. You can't trigger that request from the runner, and without it no list reaches a session.

**How can I tell whether it asked?**
Run with debug logging:

```bash
claude self-hosted-runner --log-level debug --server-auto-mode-lists all
```

Each session then produces a log line containing either `the server asked this runner to apply` or `the server did not ask this runner to apply the auto mode lists it sends`.

**The server asked, but an exception has no effect. Why?**
Exceptions live in the `allow` list, and the default mode, `no-allow`, withholds it while applying `environment` and `soft_deny`. A `soft_deny` entry then blocks its action unless the user explicitly requested it. Only `all` delivers the three lists together. The flag requires Claude Code v2.1.295 or later.

**Can the default make the classifier more permissive?**
Yes. Entries in `environment` can widen what the classifier allows as well as narrow it. `none` closes off all loosening from these lists, and it removes the `soft_deny` blocks as well.

**Who writes the entries?**
Some of them may be rules from an admin of your own organization.

**Does the orchestrator's `--debug-dir` serve the same purpose?**
That flag belongs to the orchestrator, the process that starts runners on demand, and it saves debug files to disk for each spawn request. It's unset by default, meant only for debugging, and should stay unset in production.